Rosters, scores, attendance records and personal notes are things a teacher tends to have on hand, and they can serve as the starting point for group-by-group lesson plans. When a teacher wants each group of students to get a lesson planned for it, the teacher can give those existing records to Claude for Teachers, the Anthropic product that reads such class data and plans differentiated lessons from it.